# Handover memo: storage you now look after

To the incoming operator,

You are taking over our self-hosted Claude Managed Agents deployments, where we run the server, its database, and the sandboxes ourselves. Here is what I wish I had known about where the data sits.

Begin with the database. It holds agents, sessions, and session history, but only because we set it up. A server left at its default has no database and keeps that data in memory, so the next restart wipes it. Check this on any new server before people depend on it.

A database backup is not a full copy of our data. We turned on the Files API, so each file's contents are in the file store. Ours is a bucket, and a directory is the other possibility. The database has just the name, size, and owner of each file. Vault credential secrets are split across two places. Those created since we configured the secret manager are kept there, and the older ones never moved out of the database.

On the Docker Compose host, review who belongs to the `docker` group. All of its members can read each session's `/workspace` files, including clones of our private repositories. The files remain in a volume on that host until the stack removes the volume, and no removal happens while the stack is stopped.

When a colleague asks you to delete a session, explain what the API delete leaves behind. It doesn't reach database backups, exported logs and traces, or anything the agent wrote to a memory store. The server's records of the session's model replies also remain, for 45 days by default. On our Kubernetes cluster, the session's `/workspace` volume can survive the delete as well.